Bringing a billion customers to the crypto economy is something Coinbase thinks Claude will help it do, along with building solutions for different customer segments. That expectation was voiced in Anthropic's case study by Coinbase Senior Engineering Manager Varsha Mahadevan, who also said, "AI frees up hours each week for employees across various roles." The two parts of the vision Mahadevan set out were AI support for every customer and AI support for every employee.